**The signal to start polling in the original MCP tasks design**

How did a Model Context Protocol (MCP) client know it could poll for results instead of relying on a direct reply? In the tasks proposal SEP-1686 (created 2025-10-20), the answer depended on one message from the server. When the server lacked task support, nothing extra arrived and the original request's response was the one used. When the server did support tasks, it emitted `notifications/tasks/created`, and polling could start. SEP-1686 documents a past design, and the current specification takes precedence over it.